**Q: Picture this: a fallback retry goes out to the Claude API with a credit token attached, and the API turns the token down. Is there a recommended sequence to follow after that?**

Yes. Claude Platform's example "Recovering from a rejected fallback credit retry" handles that case by stepping down: after the API rejects the credit token, the code tries a simpler retry, and it continues through progressively simpler ones. One constraint runs through the whole sequence, which is that server tools must not run twice. If you write your own version, copy both parts, the ladder of simpler retries and the care taken to avoid repeating server tool work. The example includes a sample and its result.